**Worked example: a youth mentoring program's theory of change in Claude**

A program officer wants to find thin spots in her program's logic before an evaluation conversation. She opens a chat with Claude and asks for a theory of change, the causal chain from inputs to impact:

> I run a youth mentoring program. We pair high schoolers with adult mentors for weekly meetings over a year, and the goal is higher graduation rates. Show me our theory of change, and I want to be able to click the arrows between boxes to see what assumption each one is riding on. Where are the weak links?

In Claude Academy's version of this example, the boxes run from program inputs and consistent meetings through to on-track behavior and graduation. The arrows are color-coded, with amber marking links that rest on assumption more than data. A legend separates weak assumption from stronger evidence, and follow-up buttons ask what would break a link and what should be measured.

She drills into one link: "Focus on the link between contact hours and stronger school connection." Claude names the assumption, what typically breaks it, and the early signal of whether it is holding. Clicking an arrow gives the same kind of expansion.

Next she asks Claude to redraw the chain with a family engagement component added alongside the mentoring. Claude slots the component in and shows the new assumptions next to the existing ones.

Her last request is: "For each of the arrows you flagged as weak, give me one thing I could measure this year to know whether the assumption is holding." Claude proposes one concrete item to track per shaky assumption, which gives her a data plan for the evaluation conversation.